Lena, a QA engineer at a travel booking startup, wrote a script that sent one trial message to Claude and printed "done" as soon as it finished running. Her teammate pointed out that the script never looked at what came back, so "done" did not show that anything had worked.

Checking connectivity to the Claude API ends with a step for exactly this: verifying that the test request was successful. That verification can include examining three things, namely the response status code, the response body and any error messages. Lena changes her script so that it inspects these instead of simply reporting that it finished.

This step follows two earlier ones. She first created an API key by logging in to her Claude Console account, and then used that valid key to make the test request to the Claude API.